Legacy Zero Data Retention (ZDR) changes what happens on Claude Platform while an existing workspace gets its first customer-owned Amazon S3 bucket under Enterprise Frontier Safeguards (EFS, beta). Ordinarily, Sealed Safety Data might go to Anthropic-managed storage until the switch takes effect. For an existing Legacy ZDR workspace, Anthropic instead retains no more of the workspace's data during that interval than it does on Legacy ZDR. The exception is stated for Claude Platform, for an existing workspace, and for its first bucket.